A real estate site has an agent generate listing brochures. To keep readable names on disk, a developer wrote the download step to save each brochure at whatever path `f.filename` contains.

In Claude Managed Agents, the `filename` of a session file is untrusted and should not be used as a local path. Build the path from the file ID, inside a directory named for the session. In Python, with `files` returned by `client.beta.files.list` scoped to the session:

```python
import os

out_dir = os.path.join("session_files", session.id)
os.makedirs(out_dir, exist_ok=True)

for f in files.data:
    if not f.downloadable:
        continue
    file_content = client.beta.files.download(f.id)
    out_path = os.path.join(out_dir, f.id)
    file_content.write_to_file(out_path)
    print(f"Saved {f.filename} to {out_path}")
```

Each brochure lands at `session_files/<session id>/<file id>`, and the filename appears only in the printed message.